The first-party Claude API is not a guarantee of what other platforms offer. A feature that works there may be missing on Amazon Bedrock, Google Cloud Vertex AI, Microsoft Foundry or Claude Platform on AWS, so look up its availability on the target platform before coding against it. Message threads illustrate the gap: they are in beta on the first-party API (beta `message-threads-2026-08-12`) and not supported on Bedrock or Vertex AI. When a feature is unsupported on the platform, use the first-party Claude API surface or find a different approach.